The altimate-code CLI agent connects to seven named data platforms, according to the Altimate Code plugin listing in the Claude marketplace: Snowflake, BigQuery, Redshift, Databricks, Postgres, MySQL and DuckDB. The listing counts this connectivity among the agent's 100+ purpose-built data tools. Altimate Code is the plugin that delegates dbt and warehouse work to this specialized command-line agent.